On his first morning, a contractor named Femi is handed a tool server written by another team. His access to the Claude Console has not arrived, but he wants to see whether the server starts and which tools it offers.

The client from the Rust Model Context Protocol (MCP) tutorial can do that with no credentials. It reads the Anthropic API key only when it sends a request to the Messages API, and its constructor `MCPClient::new` does not read it. Connecting to an MCP server and listing its tools therefore works without a key, and the client prints the negotiated protocol version with the tool names.

Sending queries to Claude does need the key. Once Femi has one, he can export `ANTHROPIC_API_KEY` in the shell or store it in `.env`, which the client loads when the file exists. The key must be kept secure:

```bash
echo "ANTHROPIC_API_KEY=your-api-key-goes-here" > .env
echo ".env" >> .gitignore
```